`GET https://api.anthropic.com/v1/compliance/activities` is the endpoint of the Activity Feed in Anthropic's Compliance API. Calling it on a schedule lets a security information and event management (SIEM) system take in Security posture activities as events. The request authenticates with a Compliance Access Key. That key has to cover the organization whose activities you want, and it has to hold either the `read:compliance_activities` scope or the `read:org_audit` scope.